To show an image as the virtual background in an embedded Zoom meeting, an app using Zoom's Component View (`ZoomMtgEmbedded`) passes the image URL to `client.setVirtualBackground`. Whether the feature is supported can be checked with `client.isSupportVirtualBackground()`, whose awaited result the Zoom plugin's skill in anthropics/knowledge-work-plugins stores as `isSupported`. Taking the background away again is the job of `client.removeVirtualBackground()`.

```javascript
// Check support
const isSupported = await client.isSupportVirtualBackground();

// Set virtual background
await client.setVirtualBackground(imageUrl);
```